To stop using a Claude plugin for a while, open it from your plugins list (claude.ai/customize/plugins/yours) and look for a toggle. Switch the toggle off if it's there; otherwise use the plugin's menu. When the page lacks a toggle and you added the plugin yourself from the directory or a marketplace, the menu can't turn it off. Removing the plugin is the workaround, followed by adding it again when you want it back. A plugin that was turned off comes back when you open it and turn it on. Required plugins on Team and Enterprise plans always stay on.